**Tagging Claude and hearing nothing at all**

Yusuf, a lab technician, types `@Claude` with a question in a long-running Slack message that he shares with three colleagues. Nothing happens: no answer, and no notice explaining the silence.

With Claude Tag, no reply and no notice in a group DM (a Slack direct message among several people) has two usual causes.

The first is that Claude isn't in the group DM. Claude works only in a group DM that it has been added to, so the fix is to start a new group DM that includes Claude as one of the people.

The second is that the workspace uses the earlier Claude in Slack. In that case, Yusuf should ask his admin to move the workspace to Claude Tag.

He can begin by checking whether Claude is among the conversation's members, then go to his admin if it is.